"Email updates from Anthropic" applies to a whole Claude Enterprise organization, so an Owner can't turn it off for only some members. The setting controls Anthropic's emails about new features, tips, and occasional offers. Individual members who don't want them can unsubscribe at any time with the link in any marketing email. The reverse isn't possible: while the setting is off, members cannot restart these emails on their own.